Worse-than-baseline latency with no exception raised is a possible outcome of one Claude API optimization. It happens when a call meant to carry only new messages cannot proceed and the full history goes out again, which is slower than never trying the shortcut. An SDK helper may handle this by resending or by abandoning the mechanism, reporting nothing. This is the silent failure of a message thread continue.